Five kinds of work on a user's own Pinterest accounts are gathered in one part of the MakeBox for Pinterest plugin for Claude: writing Pins from real facts, planning calendars, publishing and scheduling each Pin that has been approved, organizing boards, and reading analytics. The plugin's listing calls this part a Pinterest content manager and names it `makebox-pinterest-manager`.